**Which host does the itinovo CRM plugin connect to?**

It connects to `api-crm.itinovo.com`. The itinovo CRM plugin, listed in the Claude marketplace, includes a connector named Itinovo Crm, and the listing's "What's included" entry for it reads "Connects to api-crm.itinovo.com". The connector appears there next to the plugin's skills, such as `load-supplier-price-list` and `log-client-emails`. The plugin as a whole is for working on itinovo, a CRM for travel agencies, tour operators and DMCs, by talking to Claude.